A chart of reasoning per request worries the maintainer of a genealogy research agent. The first bar in each session is tall, several later ones are zero, and the effort level is set to `xhigh`. He suspects that the setting is being lost partway through the tool loop.

The pattern is normal for thinking with tool use in the Claude API. The first request after user input typically has most of Claude's reasoning. Later requests that only process tool results, such as a returned census record, can skip thinking altogether. That holds at any effort level, including `xhigh` and `max`, so raising the level further won't guarantee a `thinking` block on each step.

His monitoring should treat a missing block after a tool result as expected. One real cause is worth ruling out: changing `thinking` between a call and its result makes the API serve that request with thinking off.